**Timeline: Claude models in Cognition's Devin**

**Early 2024.** Cognition built Devin, its autonomous AI software engineer, at a time when the basic mechanics of an agent barely held together. Devin handles codebase migrations, bug backlogs and slipping features. Because its customers run from high-growth startups to Fortune 500 companies, its code has to be production-ready and reliable.

**Late 2024.** Silas Alberti, Cognition's SVP of Research, dates the first real jump in Claude models to Claude 3.6 Sonnet. It was the first model able to chain tools reliably and hold a multi-step task. Internal usage tripled after his team plugged it into Devin.

**As reported on July 10, 2026.** A claude.com article said that Alberti, whose team trains and tests the models behind Devin, had tried nearly every Claude model inside the product. Claude Fable 5 was the first one he would trust to leave running overnight. The article also gave results on Frontier Code, the benchmark Cognition built for grading models: about 30% for Claude Fable 5 on the hardest subset, against around 10% for the prior Opus model.

**Alberti's forecast from that article.** He predicted that in a year or two, 90% of agent sessions will be proactive. A proactive session is one in which the agent finds a problem, scans the codebase and messages the engineer with the fix. He expected agents of this kind to become the default for engineering teams. "A lot of these things we've always wanted to build at the company are now possible," he said.